**Worked example: one international parcel with the Shippo plugin for Claude**

Shippo is a shipping plugin for Claude that takes its instructions as plain-language requests. This example follows one parcel bound for another country. The requests in quotation marks are illustrations, since no fixed wording is prescribed.

**Step 1: confirm the address.** Before shipping, the sender writes, "Confirm this address before I ship," and supplies the recipient's address. Shippo validates addresses and also standardizes them.

**Step 2: rate-shop the parcel.** Rate shopping means comparing prices across carriers, the services that transport packages. The sender asks, "Compare rates for this parcel." Shippo compares live rates, and its Claude marketplace listing says that it connects users to USPS, UPS, FedEx, DHL, and 40+ carriers. From the comparison, the sender can pick either the cheapest option or the best one.

**Step 3: buy and print the label.** The next request is, "Buy the right label for this shipment." Shippo lets users buy and print labels for domestic and international shipments, with customs declarations, so this cross-border parcel is within its scope.

**Step 4: check the delivery status.** Once the parcel is on its way, the sender asks, "What is the delivery status of my package?" Shippo tracks packages across carriers.

Together, the four steps illustrate what the listing claims for the plugin's carrier connections: a shipment can be handled end to end inside Claude.